`setSpecIdRules` is the TRES Finance mutation that writes spec-ID rules, which name the acquisition lots used for a disposal. It takes a `subTransactionId` and a list of `SpecIdRuleInput` rules, and it replaces all existing rules for that outflow sub-transaction. The tres-cost-basis skill of the TRES Finance plugin for Claude Code tells Claude to always confirm with the user before executing it.

```graphql
mutation SetSpecIdRules(
  $subTransactionId: ID!,
  $specIdRules: [SpecIdRuleInput]!
) {
  setSpecIdRules(
    subTransactionId: $subTransactionId,
    specIdRules: $specIdRules
  ) {
    success
  }
}
```